**Q: We're looking at a leveraged buyout. Am I right that datapack-builder treats the downside scenario as optional but suggests including it for a deal like ours?**

Yes. The datapack-builder skill in the investment-banking plugin of Anthropic's financial-services repository describes the Downside Case as "optional but recommended for LBO analysis". It is a stress test based on industry cyclicality and the company's vulnerabilities. Claude is told to model a revenue decline reflecting recession risk or competitive pressure, and to assume margin compression under stress from volume deleverage and pricing pressure. The case also tests covenant compliance and liquidity, assesses downside protection, and documents the key risks being stress-tested.